**Comparison: playbook defaults and screening checklist in the triage-nda skill**

The triage-nda skill, in the Legal plugin of Anthropic's GitHub repository anthropics/knowledge-work-plugins, states standards for non-disclosure agreements (NDAs) in two places. One is a set of market-standard defaults that Claude applies when no NDA playbook is configured, noting clearly that defaults are in use. The other is the quick-screen checklist against which it evaluates an NDA. The two overlap but are worded differently.

| Topic | Defaults (no playbook configured) | Screening checklist |
|---|---|---|
| Term | 2-3 years standard | Agreement term of 1-3 years is standard |
| Survival after termination | Not listed separately | 2-5 years is standard |
| Trade secrets | Up to 5 years | May warrant longer protection |
| Carveouts (exclusions from confidentiality) | Four required | Five should all be present |

The four default carveouts are independently developed information, publicly available information, information rightfully received from a third party, and disclosure required by law. The checklist's five are public knowledge (public through no fault of the receiving party), prior possession, independent development (without use of or reference to the confidential information), third-party receipt (rightful and without restriction) and legal compulsion. Prior possession is the one that the defaults do not name.

On duration, the checklist adds that indefinite or perpetual confidentiality obligations should be avoided, with trade secrets as the exception.

The defaults also cover other points. They require mutual obligations unless the organization is only disclosing, exclude non-solicitation and non-compete provisions, allow no residuals clause unless it is narrowly scoped, and call for governing law in a reasonable commercial jurisdiction.